**Our app with Zoom's pre-built video UI works on my laptop. What should I check before launch?**

The Zoom plugin's pre-built video UI guide has an eight-item production checklist for apps built on the Zoom Video SDK UI Toolkit. On the security side, confirm that the JWT (the session token) is generated only on the server, that HTTPS is enabled for production, and that SDK credentials come from environment variables. In the frontend code, clean up on component unmount with `uitoolkit.destroy()`, handle network errors, and show loading states while the JWT is being fetched. For testing, cover Chrome, Firefox, Safari and Edge, and add mobile responsive testing if you are targeting mobile.